To track what Claude's reasoning costs, a developer on the Claude API can look at the response itself, which reports the tokens spent on reasoning. Those tokens are part of the bill, and they are called thinking tokens. In a tool loop, the first request after user input typically has most of the reasoning, while a request that only processes tool results can skip thinking at any effort level, including `xhigh` and `max`.